Whether a Zoom app sees one person's data or the whole account's depends on the kind of OAuth scope (requested permission) it holds. Access to data for every user in the account comes from a scope with the `:admin` suffix, such as `meeting:read:admin`, which belongs to Admin OAuth. Access confined to the authenticated user comes from an unsuffixed scope such as `meeting:read`, which belongs to User OAuth. The distinction is drawn in the scopes reference of the Zoom plugin, a partner-built Claude plugin in anthropics/knowledge-work-plugins.